`created_at_gte` and `created_at_lte` are two optional String arguments of the `anthropic_beta_agents` data source in the Anthropic Terraform provider (public beta). The first returns agents created at or after the given time, and the second returns agents created at or before it. Each bound is inclusive, so an agent created exactly at the given time is part of the result.

```hcl
data "anthropic_beta_agents" "window" {
  created_at_gte = var.start_time
  created_at_lte = var.end_time
}
```